**Protecting the cache on models without per-message effort**

Some Claude models cannot switch effort levels through a `system` message in `messages`, which is the cache-preserving method known as per-message effort. For a lengthy session on one of these models, the remaining way to switch is a new request-level value, and that can invalidate all or part of the prompt cache. A developer counting on caching should therefore decide on a level up front and leave the Messages API's top-level `output_config.effort` unchanged throughout.